**Q: Could someone paste a Python tool definition that uses Claude Opus 5.6 as the advisor with its output capped?**

This `tools` list for the Messages API adds the advisor tool (beta, header `advisor-tool-2026-03-01`), which lets your executor model consult a stronger model during generation:

```python
tools = [
    {
        "type": "advisor_20260301",
        "name": "advisor",
        "model": "claude-opus-5-6",
        "max_tokens": 2048,
    }
]
```

`model` names the advisor, and `max_tokens` is its output ceiling for each call. If you change the number, stay within two limits. It cannot go below 1024, and a value higher than the advisor model's own output cap gets a 400 error. The executor (the request's top-level `model`) must also form a valid pair with the advisor, or the API returns `400 invalid_request_error`.